`helm uninstall` is the last of three commands that stop a Helm-installed tunnel stack during removal of a Claude Enterprise MCP tunnel. The deployment is first scaled to zero, then `kubectl wait` gives the gateway pods up to 330 seconds to be deleted:

```bash
kubectl -n mcp-tunnel scale deployment/mcp-tunnel --replicas=0
kubectl -n mcp-tunnel wait --for=delete pod --timeout=330s \
  -l app.kubernetes.io/instance=mcp-tunnel,app.kubernetes.io/component=gateway &&
  helm uninstall mcp-tunnel -n mcp-tunnel
```

If the wait times out, look for a stuck pod with `kubectl -n mcp-tunnel get pods` before running the commands again. An install with a different name uses it in place of `mcp-tunnel`.